tres-onboarding, the skill that runs full entity onboarding in the TRES Finance plugin for Claude Code, instructs Claude to take the steps in order. After each one, Claude briefly summarizes what was accomplished and asks whether the user is ready to move on. A step that isn't relevant can be skipped by the user, for example rollup rules when there are no high-volume wallets that need them.